Creating an agent, memory store or deployment with Terraform means acting inside a single Claude API workspace, so the credential given to the beta `anthropics/anthropic` provider has to do the same. The options for these Managed Agents resources are a workspace-scoped API key, a federation profile scoped `workspace:developer`, a plain `ant auth login`, or an unscoped API key paired with `workspace_id`. That last pairing dates from provider 0.2.0 and excludes Admin API keys.